**Ingest, read, maintenance, media-erasure, verify: do these EFS roles all have full bucket access?**

No. These five IAM roles, created by the Terraform setup for an Enterprise Frontier Safeguards (EFS) S3 bucket, cover retained data, and each one has a narrow job for Anthropic:

- `ingest` writes under `slab/` and `media/`.
- `read` reads and lists `slab/`, `media/` and `slab-manifest/`.
- `maintenance` reads, writes and soft-deletes objects in those three folders and reads inventory reports under `inventory/`. It never removes an object version.
- `media-erasure` lists `media/` and permanently deletes object versions there, and does nothing else.
- `verify` writes, reads and deletes test objects under `verify/`, reads the bucket configuration, and may read the inventory report manifests under `inventory/`.